**We have people on Cursor and people on Claude Code. Perseus Vault should work for both groups, shouldn't it?**

Yes, according to its Claude marketplace listing. Although the plugin is titled "Perseus Vault — Persistent Memory for Claude," the listing says it works with any MCP host, that is, any application that connects to MCP tools such as the 122 that Perseus Vault provides. The hosts it names are Claude Desktop, Claude Code, Cursor, Hermes Agent and Perseus, and it adds that there are more. Both Cursor and Claude Code appear on that list explicitly.